**Knowing the person is not knowing the record**

Darnell's print shop lets customers build photo print orders through Claude. His MCP (Model Context Protocol) server has a `start_order` tool and an `add_photo` tool, and customers sign in with OAuth. He assumes that sign-in is enough for `add_photo` to find the right order. Then a customer starts one order for wedding prints and another for a calendar.

OAuth sign-in tells an MCP server which person is using Claude. It doesn't tell the server which of that person's records they mean. Whenever one person can have several records, such as several unfinished orders or two events being planned, the server still needs a handle: an ID that it gives Claude for each record.

Darnell should have `start_order` return an ID for the new order and give `add_photo` an input for that ID, so each photo reaches the intended order.